Writers on a newsletter platform log in once with their Claude accounts and return for months. To confirm that access still stands, the developer has been forcing everyone through the login screen again, and writers complain.

Signing in with Claude, a beta feature of Claude Platform, has an option that suits this: offline access. An app that asks for offline access during the sign-in can get new ID tokens later. An ID token is the signed token that carries the user's approved details, and checking that a user's access hasn't ended is one reason to fetch a fresh one. A sign-in with offline access also makes a sign-in connection. Either party can end that connection, the developer or the writer, so the platform should plan for it ending.